A zip file such as `my-skill.zip` is what a successfully packaged Claude skill looks like: the archive takes its name from the skill, contains all files, and keeps the proper directory structure so that it can be distributed. A skill in this sense is a SKILL.md file plus optional bundled resources. The archive is created on the condition that validation passes first. According to the skill-creator guide, kept in the plugin-dev plugin of anthropics/claude-plugins-official, the script that produces it is `package_skill.py`:

```bash
scripts/package_skill.py <path/to/skill-folder>
```